`allowModsToOverrideDenyRules` is an administrator option of `sec-default`, the security mod that ships inside Claude Code for organizations. A mod is a plugin whose behaviour lives in a hooks module. With the option on, the plugins a person installs may answer over a settings deny rule on the `tool.check` event, as they could before `sec-default` held deny rules. They may also answer over every other deny and every ask there, since this single option covers all that holds on that event. It is set in managed settings:

```json
{
  "pluginConfigs": {
    "cc-plugin-sec-default@builtin": {
      "options": { "allowModsToOverrideDenyRules": true }
    }
  }
}
```